Aaron's deployment agent sometimes freezes on a tool call and never recovers. His approval function returns an empty value whenever it has no opinion, on the assumption that some default or timeout takes over.

No default or timeout applies. In the TypeScript Agent SDK, the `canUseTool` callback normally returns a `PermissionResult`, which the SDK writes back over its transport as the `control_response`, the reply to the request. Returning `null` (Claude Code v2.1.199 or later) makes the SDK skip that write. It is only for an app that has already sent the `control_response` over its own channel, echoing `requestId`. In any other case the call stays blocked indefinitely, because no response is sent and permission prompts don't time out.

Aaron returns an explicit result instead:

```typescript
import type { CanUseTool } from "@anthropic-ai/claude-agent-sdk";

// isKnownSafe is the app's own function
const canUseTool: CanUseTool = async (toolName, input) =>
  isKnownSafe(toolName, input)
    ? { behavior: "allow" }
    : { behavior: "deny", message: "No rule covers this call." };
```